A study coordinator wants to run eligibility checks on volunteers as soon as they arrive and have them sign the main study paperwork later, once she knows who qualifies.

Whether that order works depends on a choice the protocol has to record. Section 10.1.1, Informed Consent Process, of the NIH/FDA clinical protocol template in the clinical-trial-protocol skill (Anthropic's anthropics/healthcare GitHub repository) asks the protocol to state whether a separate screening consent will be used. If it will not, the template says "the study consent must be signed prior to conducting study screening procedures." Her team has two routes. They can state that a separate screening consent will be used, or they can state that it will not and have each volunteer sign the study consent before any screening procedure takes place.